An operator who deletes or edits an old entry will be caught by any verifier still holding a signed statement that covered the entry. That statement, a checkpoint, commits to every entry up to that moment via a Merkle tree hash, and a fresh one is signed whenever entries are appended. Appending is the only permitted change. This tamper-evidence technique is called a transparency log. Certificate Transparency and the Go module checksum database are built on it, and so is the Access Transparency log (beta) that Claude Platform customers read through the Compliance API.